# Decision guide: matching a security need to a Claude Opus partner offering

Anthropic argued on May 21, 2026 that AI is changing how fast vulnerabilities are found and exploited, and that security teams should put highly capable models to work on their own defenses. It named three routes: using Claude directly, using a platform the team already runs, or using a services partner who knows the environment. Four of the partner offerings it described fit the needs below.

**You want attack paths mapped and a hardening plan.** Palo Alto Networks' expert-led Unit 42 Frontier AI Defense uses Claude Opus to find hidden vulnerabilities, show how they chain into critical attack paths, and build a roadmap against AI-enabled attacks. A benchmarked blueprint for machine-speed defense and hands-on transformation work accompany the analysis.

**You want flaws caught before new code ships.** CrowdStrike's Frontier AI Readiness and Resilience Service combines Claude Opus with its AI Red Team Services and proprietary agent frameworks to hunt continuously for latent zero-days in customer applications, validate findings, and speed remediation. Anthropic said more than 60% of the Fortune 500 trust CrowdStrike's platform.

**You want one workflow through to the fix.** Deloitte's Continuous Threat Exposure Management (CTEM), built on Deloitte Ascend, covers discovery, validation, prioritization, and remediation, with countermeasure design when no patch exists. Anthropic said Claude Opus's code reasoning and automated stability testing give teams confidence to remediate in hours rather than days or weeks.

**You need AI governed in production.** PwC's Claude Native Cybersecurity has two parts. Secure AI Adoption moves enterprises from sandbox to production in weeks rather than quarters, with deployment, governance, and audit evidence. Scaled Frontier Defense adds Opus-powered agentic reasoning to existing vulnerability management, detection, security engineering, and GRC (governance, risk, and compliance) workflows, within defined guardrails and auditability.